Slides that look wrong once rendered are something one presentation connector in the Claude marketplace claims to catch. By its listing's account, it looks at how every slide renders and then repairs whatever appears wrong. The connector making this claim is Beautiful.ai MCP, which belongs to the Beautiful.ai plugin and works on decks with the user in chat.